Finding out what Claude Opus 5.6 lacks on Amazon Bedrock takes the same step as it does for Claude Fable 5.2 or Claude Mythos 5.2: read the page for the one endpoint that serves it. Claude Sonnet 5.6 is in the same position. This could change if Anthropic's docs add Mantle for the two 5.6 models. Until then, their only Bedrock endpoint is `bedrock-runtime`.